# Questions and Answers: Preparing AWS for Claude Code on Amazon Bedrock

**What do I need before configuring Claude Code for Amazon Bedrock?**
You need an AWS account with Amazon Bedrock access enabled, appropriate IAM permissions, and access in Amazon Bedrock to the Claude models you plan to use, such as Claude Sonnet 4.6.

**Is the AWS CLI required?**
No. Install and configure it only if you have no other mechanism for getting credentials.

**What is the use case form?**
It is the form in which you submit use case details, and it must be completed before you invoke an Anthropic model on Amazon Bedrock for the first time. After making sure you have the right IAM permissions, go to the Amazon Bedrock console, pick an Anthropic model from the **Model catalog**, and complete the form.

**Does every developer fill it in?**
No. The submission is made once per AWS account.

**How long does approval take?**
There is no waiting period. Access is granted immediately after submission.

**We run many accounts under AWS Organizations. Does each one need its own submission?**
A single submission can cover them. From the management account, call the `PutUseCaseForModelAccess` API, and the approval extends to child accounts automatically.

**Which permission does that API call need?**
It requires the `bedrock:PutUseCaseForModelAccess` IAM permission, so check that the role or user making the call from the management account has it.